VS Code users received several changes in Claude Code 2.1.349. Files are now saved by Autosave ahead of some `sed` edits and ahead of reads through simple shell commands like `cat` or `head`. If setting `CLAUDE_CONFIG_DIR` stops `~/.claude/CLAUDE.md` from loading, a notice appears once. For width in the new look, the chat can take up the whole panel and the plan tab can be wider, both controlled by `claudeCode.transcriptWidth`, whose new option is `full`.